Whose work it is, and where it happens, decides which Claude product to choose. Someone working personally on their own files should look to Cowork or Claude Code. A team that wants to hand off work in shared Slack channels, such as turning a decision thread into a doc that the channel can watch come together, should look to Claude Tag, provided the organization is on a Team or Enterprise plan.